Catering orders at a bakery include a nested delivery object, an optional message for the cake and a time in one exact format. The developer has been stuffing sample calls into the prompt to show Claude the layout.

A Claude API tool definition has a place for those samples, the `input_examples` field. It holds an array of example input objects, and each must be valid against the tool's `input_schema`, the JSON Schema for its parameters. It is worth considering for complex tools: those with nested objects, optional parameters or format-sensitive inputs. The bakery's tool has all three. Beside `name`, `description` and `input_schema`, it could add:

```json
{
  "input_examples": [
    { "item": "sheet cake", "delivery": { "time": "14:30", "zip": "60614" }, "message": "Congrats, Ana" },
    { "item": "croissant box", "delivery": { "time": "08:00", "zip": "60601" } }
  ]
}
```

The second sample omits `message`, which validates only if the schema doesn't list it as required.